**RFP responses, translation and documentation at GitLab**

Responding to requests for proposals (RFPs), producing and translating marketing content, and keeping documentation consistent and clear were jobs of three different groups at GitLab: sales, marketing and technical writers. Sales generated and customized its RFP responses quickly, marketing generated and translated content, and the writers rewrote and improved documentation. Anthropic's case study reports that all three groups did this work with Claude, through Claude for Work.